Ending someone's Claude sign-in sessions on every browser and device, while keeping that person in the organization, takes one API call. Apps such as Claude Code must then sign in again. The call has limits: API keys, already-running cloud sessions, and scheduled routines are not ended, and the member is able to sign back in later. Security teams on Claude Enterprise do this through the Admin API's member sign-out, which was in beta when announced on November 5, 2026.